Oren picked up a plugin from a marketplace on his own initiative. It adds an automatic step that he likes, but the step doesn't happen when he uses Claude Desktop in an SSH session on his team's dev box.

Claude Desktop can leave out a plugin's hooks, which carry such steps, when it copies the plugin to the remote machine. Since this plugin doesn't come from Oren's organization, the fix is to install the plugin on the remote machine itself.

Two exceptions change the answer. If his organization relies on the plugin's hook to block actions, he shouldn't handle it this way, and should ask his administrator to define the hook on the remote machine. If his organization limits hooks, he asks his administrator to add the hook to managed settings in place of installing the plugin.